Claude in Chrome, the Chrome extension for paid plan users, can be given prompts that include a review step before a consequential action. One example for a form is: "Fill out this vendor application using information from our company info document. Pause before submitting for my review". Another asks Claude to draft replies to unread emails and adds: "Don't send, just stage them for my review."